**I'm new to this. Claude calls my tool from its code just fine, but then the script misreads what comes back. What am I doing wrong?**

With programmatic tool calling on the Claude API, Claude writes code in a code execution container, and that code has to deserialize your tool's result. Parsing failures have two fixes. Make sure the tool returns string data that Claude can deserialize, and spell out the output format in the tool's description, including the JSON structure and field types. A result carrying JSON as a string looks like this:

```json
{
  "type": "tool_result",
  "tool_use_id": "toolu_01",
  "content": "[{\"customer_id\": \"C1\", \"revenue\": 45000}]"
}
```

For this tool, the description should say that it returns a JSON array of objects, each with a string `customer_id` and a numeric `revenue`.